# Code review: a shared Claude Code project settings file

A pull request adds this `.claude/settings.json`, the project settings file for Claude Code:

```json
{
  "autoContinueAtUsageLimit": true,
  "axScreenReader": true,
  "bashEditDiffEnabled": true,
  "companyAnnouncements": [
    "Welcome to Acme Corp! Review our code guidelines at docs.example.com"
  ]
}
```

**`autoContinueAtUsageLimit`: remove it.** This key (v2.1.234 or later) controls resuming a task after a claude.ai usage limit resets. Claude Code reads it only from user settings, `--settings`, and managed settings. For a teammate who has it in none of those places, a project or local file that sets the key turns automatic continue off, which defeats the author's intent.

**`axScreenReader`: remove it.** Screen-reader mode cannot be switched on or off by a repository, and moving the line to `.claude/settings.local.json` would not help, because Claude Code ignores the key in both files. A person who wants the mode sets it in user settings or a file passed with `--settings`; an organization can use managed settings.

**`bashEditDiffEnabled`: this `true` does nothing.** The key (v2.1.269 or later) governs recording which files in a Git repository changed during a Bash command. Only user settings, JSON given through `--settings`, or managed settings can supply a `true` that counts. The rule is asymmetric: `false` in the project or local file does turn recording off, unless a higher-precedence file sets `true`.

**`companyAnnouncements`: approved.** It is an array of strings that is valid in any settings file, and it shows the organization's messages at startup. Nothing appears while the key is unset. Should the team add more entries, users can see a different one, chosen at random, at each launch after their first.